"AI Fluency for creative work", a Claude Academy course, assembles its full analytical flow using the work and workflows of one illustrator. The sequence starts with articulating the practice. It moves on to analyzing the work with the Creative Value Lens and the Production Lens, and then to applying Delegation and Diligence, which leads to different outcomes for different pieces of work.